If one option's value is enough to switch off a security feature without documentation saying so, the user is told about it as a byproduct, yet the case lies beyond the audit's scope. A reportable effect must need at least two options jointly, so that the minimal disabling set has size two or more. That threshold defines an implicit disabling finding in the Configuration Interaction Audit of the Claude Security plugin for Claude Code.